**Q: Several of our services post into the same Claude Managed Agents session on Amazon Bedrock. Do thread events say who sent a given user message?**

Look at the event's `sent_by` object. In the sample response for the beta List Session Thread Events endpoint (`GET /anthropic/v1/sessions/{session_id}/threads/{thread_id}/events`), the `user.message` event attributes the message to an AWS IAM role:

```json
"sent_by": {
  "arn": "arn:aws:iam::111122223333:role/ExampleRole",
  "role_id": "AROAEXAMPLEID",
  "type": "role_actor"
}
```

The value `role_actor` in `type` marks the sender as a role. The `arn` field gives that role's ARN, which here points to `ExampleRole`, and `role_id` holds its role ID. Be careful not to confuse this nested `type` with the event's own top-level `type`, which is `user.message`.